Least-privilege access via approved connectors, strong standards for handling data, and human validation of consequential outputs are the guardrails that CTO Joel Hron said Thomson Reuters reinforces. They sit within the company's usual method for significant capabilities, which combines structured evaluation, a limited rollout and clear governance expectations, and alongside the enterprise feedback it sends Anthropic as an active partner. Hron was describing how the company governs its pilot of Cowork.